**The `database_id` parent in the Notion API**

`database_id` is the Notion API parent type carried by a data source, and it points to the container database. In Notion's model a database is only the container, while each data source inside it owns a schema and rows. The notion-api skill's reference in Anthropic's claude-tag-plugins repository gives this shape for the parent object:

```json
{"type": "database_id", "database_id": "..."}
```